OSC 8 escape sequences make text clickable in the Claude Code status line, the bar at the bottom of the interface that shows your script's output. A link printed this way is followed with Cmd+click on macOS and Ctrl+click on Windows/Linux. The feature requires a terminal that supports hyperlinks, like iTerm2, Kitty, or WezTerm.